A 3D-printing troubleshooting bot, written in Python on Claude Opus 5.6, has a customer chat that got rejected after an earlier message was edited. The developer's workaround is a loop that guesses which pieces of old reasoning to strip out.

The Claude API can do the stripping. Thinking blocks fail the prefix check when `system`, `tools` or earlier messages changed after Claude produced them, and the beta value `"drop_block"` removes the invalid ones so the request succeeds. Here `history` holds the chat's messages:

```python
client = anthropic.Anthropic()

response = client.beta.messages.create(
    model="claude-opus-5-6",
    max_tokens=16000,
    thinking={
        "type": "adaptive",
        "block_binding": {"prefix_mismatch_behavior": "drop_block"},
    },
    messages=history,
    betas=["thinking-binding-controls-2026-08-01"],
)

print(len(response.input_transformations or []))
```

The last line counts the entries in `input_transformations`. The setting covers only this request, so later turns of the chat need it too. Dropping blocks can cost more, and it shouldn't be applied everywhere to hide errors.